The owner of a greeting-card verse shop sells each custom poem for a fixed price and wants to see the margin on every order. That takes the dollar cost of a single Claude API request, which can be computed from the token counts in the response's `usage` object.

This Python version uses the list prices per million tokens for Claude Opus 5.5. It bills 1-hour cache writes at 2x the input price and 5-minute writes at 1.25x.

```python
import anthropic

INPUT_PER_MTOK = 4.00
CACHE_READ_PER_MTOK = 0.20
OUTPUT_PER_MTOK = 20.00

client = anthropic.Anthropic()
response = client.messages.create(
    model="claude-opus-5-5",
    max_tokens=1024,
    messages=[{"role": "user", "content": "Write a retirement verse for a mail carrier."}],
)
usage = response.usage
cache_writes = usage.cache_creation
writes_1h = cache_writes.ephemeral_1h_input_tokens if cache_writes else 0
writes_5m = cache_writes.ephemeral_5m_input_tokens if cache_writes else 0
cost = (
    usage.input_tokens * INPUT_PER_MTOK
    + writes_1h * INPUT_PER_MTOK * 2.0
    + writes_5m * INPUT_PER_MTOK * 1.25
    + (usage.cache_read_input_tokens or 0) * CACHE_READ_PER_MTOK
    + usage.output_tokens * OUTPUT_PER_MTOK
) / 1_000_000
print(f"Request cost: ${cost:.6f}")
```

Switching the shop to another model means changing all three prices, since the cache-read multiplier also differs by model.